The `anthropic-beta: ce-plugins-2026-09-01` header is optional on Claude Plugins API requests such as Create Plugin (`POST /v1/organizations/plugins`), which Claude Enterprise organizations use to upload Plugins.

```
anthropic-beta: ce-plugins-2026-09-01
```

The API accepts the header but does not require it, and a request that leaves it out must send `anthropic-version`. Sending it changes the response: the `reason` values in a Plugin's `content_scan` come back with hyphens in place of underscores, so `credential_exposure` arrives as `credential-exposure`.